`citations` is an optional object on a `search_result` block in the Claude API. It holds a boolean field, `enabled`, that turns citing of the block's content on or off. The default is off, so a developer who wants citations must set the value explicitly:

```json
{
  "type": "search_result",
  "source": "https://example.com/article",
  "title": "Article Title",
  "content": [{"type": "text", "text": "Article text"}],
  "citations": {"enabled": true}
}
```